A field-survey app runs on rugged phones. Surveyors wearing gloves dislike logging in on them, so a product lead suggests letting the phone wait while the login is finished on an office laptop.

Sign in with Claude warns against this design. When an app waits for the sign-in's result, the sign-in has to be completed on the device that runs that app. Otherwise, someone else can be signed in as your user. Mobile apps fall under the rule, and so do desktop and CLI apps.

For the survey app, the surveyor signs in to Claude and approves the app on the same phone that is waiting for the outcome, and the laptop handoff is dropped. Sign in with Claude is a Beta Service, so its endpoints, parameters, and behavior can change during the beta.